**Do I have to ask Claude Tag for a pipeline summary again every Monday morning? I figured it only answers one-off questions.**

No, it can run on a schedule. One Slack message to Claude Tag sets up a standing pipeline digest that is posted to the team channel every Monday. For example:

```text
@Claude every Monday at 9am, post a pipeline digest: deals that moved stage last week, deals stalled more than two weeks, and renewals due in the next 30 days.
```

You send that once, and it becomes scheduled work that you can list or cancel later. The digest relies on account and deal records, so the channel needs a Go-to-market connection such as Salesforce, HubSpot or Gong.